Claude's reach into an external service normally matches the permissions of the person using it, because on Team and Enterprise plans every member connects to and enables a custom connector (a link to a remote Model Context Protocol server) on their own after it has been added to the organization. A shared credential breaks that match. If the connector relies on one, an API key for example, all of its users receive whatever access the credential carries.